**Following a text-plus-tool response from start to result**

Suppose Claude writes a sentence and then calls a tool while the Claude Agent SDK has partial messages on. The stream opens with `message_start`. The text block goes through `content_block_start`, `content_block_delta` text chunks, a complete `AssistantMessage` and `content_block_stop`. The `tool_use` block repeats those four steps, with its deltas carrying tool input chunks. Next come `message_delta` and `message_stop`. The tool then executes, and the following turn produces more streaming events. The final outcome arrives last, in a `ResultMessage`.